**Q: I saw Lucid in the Claude marketplace. Is the idea that Claude can actually draw Lucidchart diagrams for me while we chat?**

Yes. The Lucid connector appears in the Claude marketplace under the tagline "Ideate, diagram, and align teams," and diagram generation is the first use its listing describes. Once it is added to Claude, you can have Claude generate foundational Lucidchart diagrams directly from your conversation. The listing's word is "foundational," and it gives jumpstarting a new process map as one situation where the connector helps. It pitches the connector as a way to simplify your workflow, with the diagram produced from the discussion you are already having with Claude.